HubSpot uses Claude differently in three parts of its organization. Engineering does development work with Claude Code, which it connects to HubSpot's infrastructure through the Model Context Protocol (MCP). Marketing relies on Claude projects and artifacts to centralize campaign context and create content faster. Customer success managers turn to Claude to prepare for customer conversations and to generate personalized follow-ups.